Anthropic's full-detail text for the Claude Opus 5.6 system prompt is meant for written work, such as legal review, that comes out too terse. It bars the model from choosing its own word, page, or item target and asks for compact points with none left out. Its closing sentence divides the length:

```text
Keep any summary short and let the body run as long as the material needs.
```

The stated reason is that the reader relies on the output as the full record and will not go back to the sources. It adds length and cost, so it is not a default.